**Q: AND or OR? Claude Managed Agents gives me `stop_reason.type` and `stop_details.type`. Do both need to say `refusal`?**

OR. A Claude Managed Agents turn counts as refused when `stop_reason.type` is `refusal`, when `stop_details.type` is `refusal`, or when both are. The two fields aren't required to match, and either can be the only sign, so an AND would let real refusals slip through.

In Python, with both fields taken as dictionaries from the `session.status_idle` event that reports the turn:

```python
def was_refused(stop_reason, stop_details):
    by_reason = stop_reason["type"] == "refusal"
    by_details = stop_details is not None and stop_details["type"] == "refusal"
    return by_reason or by_details
```

The `is not None` guard is needed because `stop_details` is `null` on every turn that wasn't refused.